The domain skills.khalidsaidi.com is where the component named Guide for Sales Navigator connects. That component is one half of a two-part Claude marketplace plugin about LinkedIn Sales Navigator; the other half is linkedin-sales-navigator, which covers explaining the product and helping with prospecting plans and outreach drafts. Together the two components make up the contents of Sales Navigator Guide by Khalid Saidi, an independent guide with no LinkedIn affiliation.